An outcome has two ingredients in Claude Managed Agents: a target result for the session and a rubric. The rubric is used by a grader, and the grader is separate from the agent doing the work. Checking is tied to the target, since the grader goes on checking the agent's work against the rubric until the target is met.